In the code for an auction-house cataloguing agent, one constant holds one beta header, and every hand-built request uses it. The developer is adding a routine that has Claude rebuild the agent's notes, inspects the result, then starts a fresh conversation with it.

One constant cannot cover that routine. The rebuild is a dream, a research preview job in Claude Managed Agents that writes a new memory store from an existing store and past sessions. The workflow makes three kinds of call, and each has its own beta header:

| Call type | Beta header |
| --- | --- |
| Dream endpoints | `dreaming-2026-04-21` |
| Memory store calls | `agent-memory-2026-07-22` |
| Session calls | `managed-agents-2026-04-01` |

Creating the dream uses the first, reviewing the output store uses the second, and starting the session uses the third. With the SDK, the right header is set on each call.